**Briefing: Who Does What in a Study Drafted by the clinical-trial-protocol Skill**

At Step 4 of the clinical-trial-protocol skill in Anthropic's anthropics/healthcare repository, the file `04-protocol-operations.md` directs Claude to write Section 10.5, "Key Roles and Study Governance", in 40 lines. It sits between the 30-line Section 10.4 on future use of stored specimens and data and the 50-line Section 10.6 on safety oversight. The resulting protocol is preliminary and is not an FDA or institutional review board (IRB) determination or approval.

**Sponsor.** Overall oversight and funding rest here. The sponsor makes regulatory submissions (IND/IDE, safety and annual reports, amendments), runs monitoring and quality assurance, manages data through the electronic case report form (eCRF) and database, and handles safety reporting, study supplies and site support. Closeout covers the final report, results posting and archiving.

**Principal Investigator (PI).** The PI conducts the study per protocol and answers for compliance with 21 CFR 50, 56, 312/812 and ICH-GCP. Other duties are IRB submissions, informed consent, participant safety, data accuracy, staff supervision and training, supplies accountability, protocol deviation reporting and availability for FDA inspections. Serious adverse events (SAEs) go to the sponsor within 24 hours and to the IRB per its timeline.

**Medical monitor (if applicable).** This role covers safety oversight, SAE review and causality, dosing decisions and emergency unblinding. Stopping rule evaluation is added when there is no data and safety monitoring board (DSMB).

**Biostatistician.** Tasks include writing the statistical analysis plan (SAP), reviewing and validating sample size, generating the randomization schedule and performing analyses, including interim analyses if planned.

**Steering committee (if applicable).** Made up of the PI, sponsor, key opinion leaders (KOLs) and biostatistician, it deals with protocol design and amendments, study oversight, and publication and authorship decisions.